**Nervous about clicking the IP allowlist toggle in Claude. Will it cut everyone off the second I touch it, before I've typed any addresses?**

No. Turning on the **IP allowlist** toggle has no effect on its own, in the Claude Console or in claude.ai. You can switch it on and enter your ranges, and nothing changes until you click **Save** and confirm. After that, changes can take up to 15 minutes to apply. Claude Enterprise organizations can see a longer delay in three places: connections that are already open, the Office add-ins, and Remote Tools. Because of the delay, traffic that still works right after saving doesn't prove that your list is complete. The feature is in beta.